**`speed` on update: omitted or unsupported**

`speed` (C#, Go: `Speed`) controls fast mode for a Claude Managed Agents (beta) agent, where `"fast"` turns it on at premium prices. An update to a new model that leaves `speed` out sets it to `"standard"`, even for an agent that ran in fast mode before. Resending the value has its own condition: any setting the new model doesn't support makes the API return a 400 error, and the agent stays as it is.